No access request has to be filed by an approved company whose customers reach Claude through Claude Models on Google Cloud (Anthropic managed) or Claude Platform on AWS. Its path starts directly with agreeing to the terms, followed by contacting the account team at Anthropic. Those two moves begin the setup of Enterprise Frontier Safeguards (EFS) on either platform. The exemption from requesting access applies to companies that are approved.